**I turned off Project coordinator, so everything in our members' projects has stopped now, correct?**

Not necessarily. Turning off the **Project coordinator** setting for a Team or Enterprise organization doesn't interrupt threads that are already running in Claude Code Projects (public beta). A thread is the session Claude starts for a task, and members have to stop running ones themselves:

* **Cloud threads**: members pause their projects, which they can still do while the setting is off. They resume the projects after you turn **Project coordinator** back on.
* **Threads on a member's own computer**: the member quits the desktop app or `claude remote-control`, whichever they used to connect the folder.

Pausing a project doesn't stop a thread on a member's computer, so that case needs the second step.